Users of Claude for Excel and Claude for PowerPoint can receive newly added skills (one-click workflows) with no extra setup, because those skills arrive through a plugin that installs itself on both add-ins. Anthropic's starter skills for the two applications are also offered through it. The name of that auto-installing plugin is Financial Analysis.